Rafael's nightly job at an accounting firm started getting HTTP 400 when it looks up a skill on the Claude API. His script searches the raw reply text for keywords to guess at the cause, and he wants a dependable field to read.

On the Get Skill endpoint (`GET /v1/skills/{skill_id}`), the specific code is the value of `error.details.error_code` in the response body. Rafael parses the JSON, opens `error`, then `details`, then reads `error_code`. If it equals `organization_on_hold`, he has identified that case exactly; the endpoint's other listed value is `claude_code_key_creator_not_member`. Both come with status 400, which is why the status by itself left him guessing.

The endpoint can return the general HTTP errors too, so his script still needs a path for failures that match neither code.